**Q: Our admin UI has a toggle for showing inherited values. Can a user flip it halfway through scrolling a Claude Tag list and keep their place?**

Not with the same cursor. While you page through a list in the Claude Tag API (beta, Claude Enterprise only), only `page` changes between requests, and every other query parameter has to stay as it was. The parameter behind your toggle, `include_inherited`, selects stored or inherited values, and changing it mid-pagination returns `400`. It is named `includeInherited` in the Java and PHP SDKs and `IncludeInherited` in C# and Go. When the user flips the toggle, drop the cursor you were holding and begin the list again from the first page with the new value.